During a cleanup of her game studio's AWS account, cloud administrator Rosa finds the ID of an agent memory container that nobody on the team recognizes. She would like to learn who made it before asking around further.

She can retrieve it with the beta Claude Managed Agents endpoint on Amazon Bedrock, `GET /anthropic/v1/memory_stores/{memory_store_id}`, and read `created_by` on the returned memory store, which is a named container for agent memories. In the documented example response, that field identifies an AWS IAM role:

```json
"created_by": {
  "arn": "arn:aws:iam::111122223333:role/ExampleRole",
  "role_id": "AROAEXAMPLEID",
  "type": "role_actor"
}
```

The example's `type` is `"role_actor"`, accompanied by the role's `arn` and its `role_id`. If Rosa's response has the same shape, the `arn` tells her which role to trace.